A value that breaks a `minimum` constraint can pass unnoticed in one TypeScript route to Claude's structured outputs, the feature that makes a response follow a JSON schema. The Claude API does not support constraints such as `minimum`, so detecting a violation depends on validating the response afterward. In the Claude TypeScript SDK, the Zod helper `zodOutputFormat()` carries out response validation. The helper that skips it, and therefore misses such violations, is the plain-schema function `jsonSchemaOutputFormat()`.